**Q: I heard Claude for Outlook auto-detects government clouds, so I left `graph_cloud` out of our DoD manifest. That's fine, right?**

For a DoD tenant it isn't. Detection relies on the authority host that Outlook reports at sign-in, and DoD tenants share that host with GCC High. As a result, `graph_cloud=us-gov-dod` is always required for DoD.

Edit the Claude for Outlook manifest so that every URL starting with `https://pivot.claude.ai/?m=` finishes with:

```
&amp;graph_client_id=YOUR_CLIENT_ID&amp;graph_cloud=us-gov-dod
```

`YOUR_CLIENT_ID` is the client ID of the Microsoft Entra application your organization registered. DoD tenants need their own application because Anthropic's multi-tenant one is available only in the global cloud.